`multiagent` is the field that holds an agent's multiagent configuration in Claude Managed Agents (beta). Its shape is `{type: "multiagent_20261001", workflows?, subagents?, advisor?}`. The three members are optional, and each one is written as `{type: "enabled"}` or `{type: "disabled"}`. An existing agent can still carry the older `coordinator` type in place of `multiagent_20261001`.

```json
{
  "multiagent": {
    "type": "multiagent_20261001",
    "subagents": { "type": "enabled" },
    "workflows": { "type": "enabled" }
  }
}
```